**Q: From what I can tell, claude-tag-troubleshoot is for fixing my @Claude setup rather than connecting to an outside service. Do I have that right?**

Yes. The `claude-tag-troubleshoot` plugin in the `anthropics/claude-tag-plugins` repository is a helper plugin for configuring and debugging @Claude agents. Its topics are agent scopes, profiles, connections and plugin/skill loading. It follows the same `skills/<name>/` folder layout as the repository's service plugins, but the content differs: it ships one slash command plus two skills that are documentation-only. It is the plugin to look at when the question is about how an @Claude agent is configured or how its plugins and skills load.